Students on a music-theory course want an "export this lesson" button, and the Java developer also wants logs to show which reply from `claude-opus-4-8` the next question will follow.

The app uses message threads, a beta feature where each later request sends only new messages plus the `id` of the previous response. The SDK helper already tracks both values, so no separate bookkeeping is needed. `thread.messages` holds the full conversation for the export, and `thread.previous_message_id` holds the response `id` that the next turn continues from.

| SDK | Full conversation | Next turn continues from |
| --- | --- | --- |
| Python, Ruby | `thread.messages` | `thread.previous_message_id` |
| TypeScript | `thread.messages` | `thread.previousMessageId` |
| C# | `thread.Messages` | `thread.PreviousMessageID` |
| Go | `thread.Messages()` | `thread.PreviousMessageID()` |
| Java | `thread.messages()` | `thread.previousMessageId()` |
| PHP | `$thread->messages()` | `$thread->previousMessageId()` |

The Java export button therefore reads `thread.messages()`, and the log line reads `thread.previousMessageId()`.